An encrypted backup of self-hosted Claude Managed Agents on Kubernetes is tested in a separate database owned by the role in your connection string. A database administrator, connected to the `postgres` database, makes it:

```sql
CREATE DATABASE <database>_restored OWNER <role>;
```

The `age` tool then decrypts the dump with the backup key and pipes it onward, using your own file paths and a connection string that names `<database>_restored`:

```bash
age -d -i cma-backup.agekey cma_server-<old-version>.dump.age \
 | PGSSLMODE=require pg_restore -d '<connection-string-for-restored-database>' --no-owner --exit-on-error
```

The receiving tool is `pg_restore`, whose major version has to match the database server's.